**Q: Done with my demo. How do I clean up the agent, environment and session?**

Archive them. Claude Managed Agents resources each have an `archive` method on the Anthropic Python SDK's beta surface, and each takes the resource's ID:

```python
client.beta.sessions.archive(session.id)
client.beta.environments.archive(env.id)
client.beta.agents.archive(agent.id)
```

The Claude Cookbook notebook for MongoDB Atlas and Managed Agents (June 22, 2026) archives in that order: session, environment, agent. It waits for the session to reach idle status first, by calling `wait_for_idle_status(client, notes_session.id)`. That helper is imported from the repository's `utilities.py`, so it is available when you run from a clone of the repo. The notebook removes its throwaway MongoDB data in a separate step, dropping the demo collection with `notes.drop()`.